# A weather plugin that needs each user's key

Lucía's plugin calls a weather service that requires an API key. While testing, she pasted her own key into the MCP server's headers and into an example in the README. Now she wants to submit to the Claude plugin directory, where each user should supply a key of their own.

Validation in the developer portal blocks real credentials in any plugin file, documentation and examples included. A credential in an MCP server's headers appears in the report as **Secret in MCP headers**.

The feature that fits is `userConfig` in `plugin.json`, the plugin's manifest. Lucía adds a `userConfig` entry for the key with `sensitive: true`, so the plugin asks for the value. Wherever the key was pasted, she refers to it in the form `${user_config.KEY}`, and she removes the real value from the README example as well.